**Q: Python example for storing channel instructions for Claude in Slack? Also unsure which IDs go in.**

With the Claude Tag API (beta, Claude Enterprise only), pass Slack's own IDs: the workspace ID, and the channel ID shown in the channel's details in Slack.

```python
import anthropic

client = anthropic.Anthropic()

channel = client.beta.organization.claude_tag.slack_channels.create(
    slack={"workspace_id": "T01ABCD2EFG", "channel_id": "C05HJKL6MNP"},
    settings={"instructions": "Answer in the language of the question."},
)
print(channel.id)
```

Be careful with channels that were set up earlier. In that case the request overwrites whichever settings you send and leaves the rest as they were, so this call would replace existing `instructions`. Making changes requires an Enterprise Admin API key with `write:claude_tag` in addition to `read:claude_tag`, and the call doesn't add Claude to the channel in Slack.